**Who marks text as coming from outside: Claude or my app?**

*Total beginner. My Claude API tool fetches messages from a shared mailbox. Does something tag them automatically, or is that on me?*

Your application's code does it. When a tool passes on third-party text, have the code add a statement of its origin to that same tool result. For a mailbox tool, the result can say that what follows is the body of an email from an outside sender.

This is useful with async tools, where text in one tool's output can look like the result of another call that is still running, and Claude sometimes treats it as real. The label lowers that risk but doesn't remove it, so keep approvals for risky steps enforced in code.